**Troubleshooting Computer Use in the Claude Desktop App**

Computer use, in beta for Pro, Max, and Ultra plans on macOS and Windows, lets Claude operate desktop apps from Claude Cowork and Claude Code by clicking and typing.

**The task made no progress while I was away.** Claude can keep going without you, but only on an active desktop. Confirm that the computer stayed on and awake and that the Claude Desktop app stayed open.

**A long workflow went wrong partway.** Complex multi-step workflows can be difficult for computer use. Try the task a second time.

**Claude isn't interacting with an app.** Three causes are possible. Claude asks permission before accessing each application, and the prompt must be approved first. The app may be one of the sensitive kinds blocked by default, such as investment and trading platforms or cryptocurrency apps. Or it may be on your app blocklist, the list of apps you have barred, in which case Claude's requests to use it are denied automatically.

**Chrome opened although I never approved it.** An action in one app can affect another. If Claude clicks a link in your email app, the link might open in Chrome. Claude can be kept from seeing that Chrome window, but the link can't be stopped from opening.

**The "Chat" and "Cowork" options are gone from my message box.** You have the new Claude experience, which combines the two, so some steps may look different. It is rolling out to Pro, Max, and Ultra plans, and it reaches Team plans (in beta) and Enterprise plans where Chat and Cowork unified is turned on. Team and Enterprise plans don't have computer use at this time.